**Q: Before I run the AWS Terraform for the Claude apps gateway in our shared account, what permissions do its IAM roles get? I'm worried it will reach other resources.**

The module in `examples/gateway/aws/terraform` (anthropics/claude-code) creates two least-privilege roles. The task role gets Bedrock invoke permission on the Anthropic model ARNs. The execution role gets `secretsmanager:GetSecretValue` on exactly the three secrets the module itself creates, referenced by ARN, plus the AWS-managed ECS execution policy. Those three secrets are `gateway-postgres-url`, `gateway-jwt-secret` and `gateway-oidc-client-secret`. The inline policies are scoped to these two roles, so the module's README states that nothing else in the account is touched.